Tests for Rust code that calls the Claude API can run against queued replies. First add the beta SDK as a dev dependency with the `test-util` feature:

```bash
cargo add --dev anthropic --features test-util
```

In the test, create the mock with `let api = anthropic::transport::mock::MockHttpClient::new()`, line up a response such as `api.push_message(Message::mock("Hi"))`, and hand `api.client()` to your code.